The baseline in a Claude API preserved-thinking measurement is the share of conversations that have a first break, meaning a turn where a replayed thinking block first failed to match the conversation before it. Each conversation's first-break turn is then compared against the harness, the application code that builds requests. A client-side digest helps here: hash the canonical `system`, the name-keyed `tools`, and `messages` up to each replayed thinking block. The request whose digest changed is the one right after the edit.